Half-finished code sits in a folder called `first-mod` on Samuel's laptop. He wants to try it in Claude Code right now without installing something that he is still changing every few minutes.

The `--plugin-dir` flag of Claude Code is made for this. It loads a plugin directory for one session without installing it. Samuel's folder is a mod, a plugin whose `hooks/hooks.json` points to a JavaScript or TypeScript file of event handlers, so the flag loads it like any other plugin directory. From the folder's parent directory he runs:

```bash
claude --plugin-dir ./first-mod
```

The flag applies only to that session, so he passes it again the next time he wants the mod. When he changes the mod's code during an interactive `--plugin-dir` session, Claude Code hot-reloads it. Mods require Claude Code v2.1.287 or later, which `claude --version` confirms.